**On claude.ai I can add our GitHub Enterprise Server plugin marketplace at the organization level or in my personal settings. What's the practical difference?**

The difference is whose credentials fetch the repository. Anthropic's backend does the fetching in both cases.

In the claude.ai organization plugin settings, the backend fetches and syncs the marketplace with the GitHub App created when an Owner connected GitHub Enterprise Server (GHES) to Claude Code. Once the marketplace is added, individual users need nothing.

In claude.ai user settings, the backend uses the GitHub Enterprise connection of the person who submits the marketplace. That person needs their own GitHub Enterprise account connected to Claude.

To avoid per-user setup, choose the organization settings. GHES support is available on Team and Enterprise plans.